Diagnosing Reddit Pixel, Conversions API, attribution, CPA and budget pacing is one part of what a Claude marketplace plugin claims to handle for Reddit advertising. The same listing adds Reddit Ads audits, review of community and keyword targeting, and drafts of transparent Reddit ad creative, with every one of these jobs done through read-only skills. The plugin making these claims is Reddit Ads Optimizer – Automations.app.